**`tool_set_changed` vs `tool_schema_changed`: difference?**

Both are preserved-thinking prefix breaks on the Claude API with kind `tools_changed`, meaning that the `tools` sent now differ from those in effect when the replayed thinking was produced.

`tool_set_changed` is about membership: a tool was added or removed after the first request. The `prefix_diff.py` script prints `tools: X added` or `removed`. Look for code that mutates `tools` after session start or fetches a tool listing per request.

`tool_schema_changed` is about text: the names match, while a description or schema differs. The script prints `tools: X description changed at char N`. Look for descriptions or schemas that are built from templates or from application state.